The quest-dialogue editor for an escape-room designer is half TypeScript (the web tool) and half C# (the room-control software). Both halves send raw HTTP requests to Claude through Google Cloud, and the developer wants a library to take over the credentials and URLs.

Claude Models on Google Cloud (Anthropic managed) is the Claude API run by Anthropic and accessed through a Google Cloud project. Its SDK client, in beta, comes as a dedicated package in each of these languages.

For TypeScript, this command provides `AnthropicGoogleCloud`:

```bash
npm install @anthropic-ai/google-cloud-sdk
```

For C#, this one provides `AnthropicGoogleCloudClient`:

```bash
dotnet add package Anthropic.GoogleCloud
```

The C# class name ends in `Client` and the TypeScript name doesn't. In either language, the client resolves Google credentials and builds the base URL from the project, location, and workspace ID.